Before deleting an old helper function, Fatima asks Claude Code to check whether anything in her team's codebase still calls it. No list of callers comes back, and she is close to concluding that the function is unused. Then she reads what Claude Code actually reported:

```text
The search failed, so this is not a "no matches" result: matches may exist
```

This tool error means that the search itself failed. A search that finishes and finds nothing supports the idea that the function has no callers, but a failed search gives no such evidence. The message must not be read as proof that nothing matches, and it states outright that matches may exist. Fatima treats the question as still open and leaves the function in place until she has a result from a search that completed.